**New to Claude Managed Agents and working in Python. What are the calls to check on a session, shelve it, or get rid of it?**

All three are methods on `client.beta.sessions` in the Python SDK, and each takes the session's ID. Managed Agents is in beta. With `client` as your API client and `session` as an existing session:

```python
retrieved = client.beta.sessions.retrieve(session.id)
print(f"Status: {retrieved.status}")

# Shelve it: blocks new events, keeps history
client.beta.sessions.archive(session.id)

# Or remove it permanently
client.beta.sessions.delete(session.id)
```

The object that `retrieve` returns has a `.status` field, which is `idle`, `running`, `rescheduling` or `terminated`. That value matters for the other two calls, since a `running` session can be neither archived nor deleted until it has become `idle`.